Priya builds apps for Atlassian's Forge platform and wants Claude set up for that work without assembling the pieces one at a time. She wonders whether a single package exists for it.

The Claude marketplace lists a plugin called Atlassian Forge Skills. Its listing describes it as a "Forge app builder skill bundle with Forge MCP configuration for Atlassian Forge workflows." The plugin therefore holds two things together: skills focused on Forge, and the MCP configuration for Forge.

That pairing fits Priya's question, since both parts come in one plugin. To find it, she opens the listing at https://claude.com/marketplace/plugins/atlassian-forge-skills, which offers an install option and a link for viewing the plugin's source.